Enterprise Admin API keys, the credentials used to call the Plugins API in a Claude Enterprise organization, are owned by the organization rather than by the individual who created them. A key therefore continues to work after its creator leaves. These keys should not be shared, and they should never be checked into source control.